**Q: I keep tweaking a plugin's hooks and restarting my Agent SDK session every time to test them. Is there a faster way? My teammate is on Python and I'm on TypeScript.**

Neither of you needs a new session, but the method differs by language. In the TypeScript Agent SDK, call `reloadPlugins()` on the `Query` object, which is what `query()` returns. It applies changes to a plugin's skills, commands, agents, or hooks in the running session:

```typescript
// q is the Query object that query() returned
await q.reloadPlugins();
```

The Python Agent SDK doesn't expose an equivalent method. Your teammate should instead send `/reload-plugins` as a prompt in the session that is already running.